An in-house IP counsel finished setting up her legal assistant weeks ago, and now one escalation contact has left the company. She wants to fix that single entry, with no wish to sit through the whole setup questionnaire again or to edit a configuration file by hand.

The ip-legal (IP Counsel) plugin in Anthropic's claude-for-legal GitHub repository has a skill for this, called `customize`. It changes one thing in the IP practice profile without re-running the cold-start interview, which is the interview that first writes the profile, and without hand-editing YAML. She runs it by typing:

```
/ip-legal:customize
```

The command takes as its argument a section name or a description of what she wants changed. The skill is also meant for requests phrased as "change my [thing]", "update my profile", "edit my config" or "customize".